**Continuing to work in VS Code while a command is still running**

A command or sub-agent that is already running in Claude Code for VS Code does not have to hold up the session: it can be sent to the background with "Run in background". To see what background shells and Monitors have produced, look at their cards in the agent map, which display that output. Both additions were VS Code features of Claude Code 2.1.287, released October 1, 2026.